**Case study: auditing an inherited repository**

An engineer takes over a service whose handover note says only that it "uses Claude Models on Google Cloud." Without a parenthetical, that name covers two separate offerings, so the note settles nothing.

The first candidate is Claude Models on Google Cloud (Anthropic managed). Anthropic runs it: it is the Claude API, entered through a Google Cloud project, where callers present Google credentials, Google Cloud IAM (Identity and Access Management) governs access, and charges arrive through Google Cloud Marketplace. The second candidate is Google Vertex AI, which Google operates. Claude there now goes by "Claude Models on Google Cloud (Google managed)" and belongs to Google Cloud's Agent Platform, with endpoints, a request format and a feature set of its own.

The engineer gathers three kinds of evidence.

1. **Client names.** A search of the code finds `AnthropicGoogleCloud`. A client name containing `GoogleCloud` (`googlecloud` in Go) marks the Anthropic-managed platform. A name containing `Vertex` (`vertex` in Go), such as `AnthropicVertex`, would have marked Vertex AI.
2. **Hosts.** Request logs show `claude.googleapis.com`, the Anthropic-managed host. Vertex AI traffic goes to a host with `aiplatform` in it, for example `aiplatform.googleapis.com`.
3. **Roles.** The project's IAM policy grants `roles/claude.user`. That role, `roles/claude.admin` and `roles/claude.viewer` are the Anthropic-managed set. Vertex AI relies on Google's own roles for Vertex AI.

All three agree, and the engineer rewrites the note with "(Anthropic managed)" attached. Had the client, the host and the roles all been unavailable or inconclusive, the next step would have been to ask the previous owner which offering the service uses.